Server-managed settings for Team and Enterprise logins changed in Claude Code 2.1.316. Settings that Claude Code fetches from Anthropic's API now apply without showing an approval prompt. The release paired this with a second rule for locally kept data: a stored copy of the settings that doesn't verify is refused.